Setting `git.repository_skills` to `false` is not a safeguard against instructions stored in a repository.

```yaml
git:
  repository_skills: false
```

With this value, a self-hosted Claude Managed Agents server stops pointing agents to the skills in the repository's `.claude/skills` directory, and it does nothing more. Agents can always read those skills. Anyone who can commit to the repository can therefore still instruct the agent, so check who has commit access before attaching it to a session.